Browser use on Claude Platform suits two kinds of work. The first is a task that remains within webpages and involves acting on them, such as typing into a search box and clicking a result. The second is any case where pages build their content with JavaScript. Claude works in a browser that the developer's application runs. A task that calls for a whole desktop belongs to the computer use tool, which operates through screenshots and coordinates alone.